A law firm partner remembers a similar policy fix drafted for a different engagement last spring and expects Claude to look it up while working on today's one.

Whether that can happen depends on a single setting. In the `regulatory-legal` plugin from Anthropic's anthropics/claude-for-legal repository, the policy-redraft skill can work within matter workspaces, where each matter has its own folder and a `matter.md` file. The skill's instruction is: "Never read another matter's files unless `Cross-matter context` is `on`."

If `Cross-matter context` is not `on`, Claude keeps to the active matter's files and does not open the earlier engagement's folder. The partner would need that setting `on` before Claude could read the other matter's files.